**Does a thread error extend the thread's life or use tokens?**

It does neither. When the Claude API refuses a request with one of its message thread errors (beta header `message-threads-2026-08-12`), the refusal happens ahead of any model work, so the token count is zero, the stored thread is untouched, and the expiry time doesn't move. `error.type` gives only the broad class: `invalid_request_error` for a 400 and `not_found_error` for a 404. To tell the cases apart, read `error.details.error_code`, where the 404 appears as `thread_not_found` and the 400s appear as `thread_fingerprint_mismatch`, `thread_already_continued`, `thread_continue_in_flight`, or `thread_unsupported_request`.